**`QtVideoWidget`: class shape and frame conversion**

`QtVideoWidget` is the Qt renderer example in the Zoom plugin's Video SDK Linux guide, from Anthropic's knowledge-work-plugins repository. It inherits from `QWidget` and from `IZoomVideoSDKRawDataPipeDelegate`, the interface that receives raw YUV420 frames. For every frame it allocates `width * height * 3` bytes, converts YUV to RGB into that buffer, and wraps the result in a `QImage` of format `QImage::Format_RGB888` with a cleanup function that deletes the buffer.

```cpp
class QtVideoWidget : public QWidget, public IZoomVideoSDKRawDataPipeDelegate {
```

```cpp
unsigned char* rgbBuffer = new unsigned char[width * height * 3];
ConvertYUV420ToRGB(data->GetYBuffer(), data->GetUBuffer(), data->GetVBuffer(),
                  width, height, rgbBuffer);
```